**Glossary: terms for enabling fallback credit on Claude Platform**

**Fallback credit.** A Messages API feature, in beta, that lowers the cost of retrying a refused request on another model. The refusal returns a token, and the retry sends it back as `fallback_credit_token`. Managed Agents does not offer it.

**Beta header.** The means by which a request gains access to experimental features and new model capabilities that have not yet become part of the standard API. Fallback credit's beta status is why it needs one.

**Four-header platforms.** The Claude API, Claude Platform on AWS, Claude Models on Google Cloud (Anthropic managed) and Microsoft Foundry. Any one of these values works for fallback credit:

- `fallback-credit-2026-07-01`
- `server-side-fallback-2026-07-01`
- `fallback-credit-2026-06-01`
- `server-side-fallback-2026-06-01`

**Two-header platforms.** Amazon Bedrock, Amazon Bedrock (bedrock-runtime) and Claude Models on Google Cloud (Google managed). The choices are `fallback-credit-2026-07-01` and `fallback-credit-2026-06-01`. With the four platforms above, that makes seven in all.

**June-dated headers.** The two values ending in `2026-06-01`, both still listed options. Their reach is unequal: `fallback-credit-2026-06-01` appears for all seven platforms, whereas `server-side-fallback-2026-06-01` appears only for the four-header platforms.

**Microsoft Foundry.** One entry for header purposes, with all four values above as choices. For model support it splits in two, because Microsoft Foundry (hosted on Azure) and Microsoft Foundry (hosted on Anthropic) list different models for fallback credit.